**Q: As far as I know, MCP sampling can't call tools, so my server fakes it with prompting and custom parsing. Is that still the only way?**

That was the situation before SEP-1577 (Sampling With Tools, created 2025-09-30). The proposal added two optional params to the Model Context Protocol `sampling/createMessage` request:

```typescript
// inside CreateMessageRequest.params
tools?: Tool[]
toolChoice?: ToolChoice

interface ToolChoice {
  mode?: "auto" | "required" | "none";
}
```

`Tool` is the existing MCP type, reused as is, while `ToolChoice` is new. The client must have the `sampling.tools` capability, and under the proposal the request must fail with an error if it is missing. Your server runs the tools itself and calls sampling again with the results. The SEP is Final and a historical record, so check the current MCP specification for later changes.